The canva-creator skill, included in Anthropic's small-business plugin, always exports a Canva design to a permanent PNG before presenting it to the owner. Its reasoning is that job success doesn't mean the design rendered correctly. A related gate forbids embedding `design.canva.ai` URLs in messages, because those URLs expire.